**Removing or toggling a plugin that came from claude.ai**

To remove a plugin that Claude Code synced from your claude.ai account, go to claude.ai and turn it off there. Switching it on or off is possible inside Claude Code, except when your organization has marked the plugin as required. The place for that is the **Installed** tab in `/plugin`, which shows synced plugins in terminal sessions starting with Claude Code v2.1.273.